**I've written plenty of SQL, but I'm unsure what to put in the sample reasoning steps for a step-by-step Claude prompt. What should they cover?**

Follow the decisions that build the query. The chain-of-thought examples in the Claude Cookbook guide "Text to SQL with Claude" (September 23, 2024), whose Python code uses `claude-sonnet-5-5`, put numbered steps in `<thought_process>` tags. The steps name the tables, any join, the filter, and what to return.

For "List all employees in the HR department.", the steps join `employees` and `departments`, match `employees.department_id` with `departments.id`, filter for HR, and return only the employee names. For "What is the average salary of employees hired in 2022?", they work with the `employees` table alone, filter for hires in 2022 using the year of `hire_date`, and calculate the average of the `salary` column for the filtered rows.